A session that has been deleted, one that never existed, one that is `pending`, and one in an organization outside your key's reach share a single outcome when you request their messages. The status code therefore does not prove that the session ID is wrong. In each situation, the Compliance API's remote session messages endpoint, `GET /v1/compliance/apps/sessions/remote/{session_id}/messages` (Claude Enterprise only), returns 404 Not Found.